**An example I copied sends `anthropic-beta: ce-plugins-2026-09-01` when listing plugins. I figure the call fails without it, correct?**

That header is optional. The Claude API's List Plugins endpoint (`GET /v1/organizations/plugins`) accepts `anthropic-beta: ce-plugins-2026-09-01` but works without it. If you drop it, the request must carry the `anthropic-version` header, as this one does:

```bash
curl https://api.anthropic.com/v1/organizations/plugins \
    -H 'anthropic-version: 2026-10-21' \
    -H "Authorization: Bearer $ANTHROPIC_API_KEY"
```

Omitting both headers doesn't meet the endpoint's requirements. Headers also don't change who has access: the Plugins API serves Claude Enterprise organizations only, not Claude Platform (Claude Console) organizations or organizations with HIPAA readiness enabled.